**The managed settings file in a self-hosted runner image**

The managed settings file in a runner image is a policy source for Claude Code cloud sessions that run in a self-hosted environment. By default, Claude Code uses it only when server-managed settings (the policy it fetches from a central place) deliver no policy key. One exception exists: certain keys are read from every admin source, so those keys count from the runner's file either way. An organization that wants both sources applied can opt in by setting `managedSourcesBehavior` to `"merge"` instead of the default `"first-wins"`.